**Adding a grader during the workshop**

A participant in the Eval-Driven Agent Development workshop (anthropics/cwc-workshops) who asks Claude for another eval grader gets a newly written one by default. Ready-made solution graders exist, but the workshop's CLAUDE.md tells Claude to leave them unimported until a request for them comes. The code that runs the eval should stay unchanged for the duration of the workshop. In file terms, the new grader goes into `src/graders.ts`, the solutions stay under `src/graders/...`, and the untouched runner is `src/eval-runner.ts`.